**Q: Claude keeps reading my instructions differently from how I meant them. I've reworded the prompt three times. What else can I try?**

Add examples to the prompt. According to the evaluation set of the Claude Cookbook "Retrieval augmented generation" guide (July 2, 2024, written for Claude 3-era models), including examples reduces misinterpretation of instructions and leads to more accurate outputs from Claude. Suppose you ask for a short summary of each meeting note and the results don't match what you pictured. Alongside the instruction, include a sample note and the summary you would want for it, so the prompt shows the intended result as well as describing it.